**Failed diffs or false edits on a self-hosted runner**

Diffs that fail, diffs that report false edits, and partial clones that require a full fetch are side effects announced for the Claude Code self-hosted runner on December 15, 2026. They trace to a breaking change in version 2.1.348: most filters configured for a clone, though not plain Git LFS, were skipped by git reads made without workspace trust.